# Worked example: two Amplitude projects in the EU data center

An admin wants Claude Tag to answer funnel and retention questions about two Amplitude projects, one for a web app and one for a mobile app. The team signs in to Amplitude at `app.eu.amplitude.com`, which means that Amplitude hosts its data in the EU data center.

**Route.** The sign-in address decides it. **Sign in to Amplitude as Claude** suits teams that want Claude to create charts or update dashboards, but it connects to the MCP server for the US data center. The API key route works with US or EU data and can be limited to read requests, so the admin uses **Paste an API key**.

**Number of credentials.** Keys belong to one Amplitude project, so two projects need two key pairs and two credentials. The connector sends each pair with HTTP Basic authentication: the API key is the username and the secret key is the password.

**Form.** On a new bundle's page, the admin clicks **Add** under **What's in it**, selects **Connector** and **Amplitude**, keeps **Paste an API key**, and clicks **Continue to Amplitude**. With **Use an API token** selected, the web project's values are:

| Field | Value |
| :- | :- |
| Claude's API key | The web project's API key |
| Claude's secret key | The secret key generated for this connector |
| Allowed websites | `analytics.eu.amplitude.com`, replacing the preset `amplitude.com` |

**Connect** saves it. The credential accepts every HTTP method at first, so the admin restricts it to `GET` before adding places to the bundle. The mobile project's credential needs its own keys, the EU host and the same restriction.

**Plugin.** Claude runs these queries through Amplitude's Dashboard REST API. The admin adds a plugin that covers Amplitude on the **Skills and plugins** tab, so that Claude knows how to call that API.